**Can I set an external key's geo to a region outside the US?**

*I thought the `geo` field on an external key took any region code. Can I update mine to something else?*

No. On the Claude API's Update External Key endpoint (`POST /v1/organizations/external_keys/{external_key_id}`), the `geo` body parameter sets the data residency geo of the CMEK external key config, and only `us` is supported. The parameter is optional and accepts either `"us"` or null:

```json
{"geo": "us"}
```

There is also a timing condition. Once any workspace references the config, `geo` cannot be changed. If you are updating another field such as `display_name`, simply omit `geo`; the endpoint is a partial update and leaves omitted fields unchanged.